Switching logins on the command line seems to change nothing for the developer of a crossword-hint app: Terraform keeps acting with another credential and prints no warning. A line in the shell's startup file, left from an earlier experiment, exports an API key.

This follows the credential order of the Anthropic Terraform provider (`anthropics/anthropic`, in beta) on the Claude API. An exported `ANTHROPIC_API_KEY` or `ANTHROPIC_AUTH_TOKEN` silently takes precedence over every profile, whether it's an `ant auth login` sign-in or a Workload Identity Federation profile. The exception is a provider block that sets `profile` itself.

Two fixes work. The developer can stop exporting both variables, or name the profile in the block, which then isn't overridden by them:

```hcl
provider "anthropic" {
  organization_id = var.organization_id
  profile         = "default"
}
```